The authentication history in the Claude Console (https://platform.claude.com/keys/workload-identity?tab=history) records why a Workload Identity Federation token exchange was denied. The API response is only a `401` saying `Authentication failed`, but the attempt's history entry carries the deny reason. One example is `match_subject_prefix`, shown when the JWT's `sub` claim does not satisfy the federation rule's `subject_prefix`. Another is `workspace_id_required`, shown when the rule covers multiple workspaces and the request specifies none.